A teammate reports that an Agent Skill on Claude Platform does not activate when expected. The place to look is the text that Claude relies on when it decides whether a Skill should be triggered for the task at hand. That text has to make clear both the job the Skill performs and the situations that call for it. It lives in two particularly critical metadata fields, `name` and `description`.